A nightly job at an insurance company copies Claude plugin records into a data warehouse, skipping any whose modification time is unchanged. It missed a late scan verdict and a change in who could use a plugin.

The cause is the exact meaning of `updated_at` in the Plugins API for Claude Enterprise organizations. The timestamp changes when the served version (the one members receive) changes, when the plugin becomes pinned, and normally when a new version is stored. A waiting version, one stored ahead of being served, changes it on becoming the served version, not necessarily when stored.

Installation settings, shares, and a change to `content_scan` alone leave `updated_at` untouched. The job should page through `GET /v1/organizations/plugins?limit=100` on every run and read `content_scan` for each plugin. Comparing `latest_version_id` with the previous run's value reveals a waiting version.